Three steps into a furniture-ordering task, an interior design app's assistant tries to add the same sofa a second time. The cause turns up in the Python code: every request is built from the customer's original sentence plus the newest result, and the earlier steps are dropped.

With tool use on the Claude Messages API, the remedy is a single running `messages` list. Create it once, before the agentic loop (the loop that runs tools and returns their results to Claude), and append to it without ever rebuilding it. Passing that same list each time means every request includes the complete prior context.

```python
messages = [{"role": "user", "content": "Order a sofa and two lamps for the den."}]

# inside the loop; tool_results holds this turn's tool_result blocks
messages.append({"role": "assistant", "content": response.content})
messages.append({"role": "user", "content": tool_results})
response = client.messages.create(
    model="claude-opus-5-6", max_tokens=1024, tools=tools, messages=messages
)
```